Writing her own provisioning code for a library-catalog chatbot, a developer reaches the encryption key for the Claude safety-data bucket. Her draft makes the key multi-region and adds Anthropic's account to its policy, which seems the obvious way to grant access.

The setup file for customer-owned storage, a feature of Enterprise Frontier Safeguards (EFS, in beta) on Claude Platform, does it differently, and resources created another way need to match that file. It creates a single-region KMS key in the same AWS account and region as the Amazon S3 bucket, with rotation on. Her account administers the key. The key policy names neither Anthropic nor the IAM roles that Anthropic assumes.

She changes the draft accordingly: single-region, placed beside the bucket, rotation enabled, and no Anthropic account or role listed in the key policy.